To decide which GitHub repositories Claude uses in one Slack channel, one workspace, or all of them, an Owner or Claude Tag Admin edits that place's row under **Assign access**. The **Slack** row covers every workspace and channel, and **Add place** adds an unlisted one. Clicking **Select access** (or the repositories already picked) in the **Access** column opens a picker of repositories, with bundles of repositories under **Bundles**; **Save changes** finishes the job. These controls are on the **GitHub** page, opened from **Organization settings > Claude Tag**, **Claude's access**, **Claude's connectors** tab.